`match event.type:` sorts streamed events into three cases in the Python quickstart for Claude Managed Agents (beta). For `agent.message`, the code walks `event.content` and prints `block.text` from every `text` block. For `agent.tool_use`, it prints the tool's name, found in `event.name`. For `session.status_idle`, it breaks, because the agent has finished.

```python
for event in stream:
    match event.type:
        case "agent.message":
            for block in event.content:
                if block.type == "text":
                    print(block.text, end="")
        case "agent.tool_use":
            print(f"\n[Using tool: {event.name}]")
        case "session.status_idle":
            print("\n\nAgent finished.")
            break
```